**Client registration in the Model Context Protocol: the third option from SEP-991**

Before an OAuth authorization server can issue a token to a Model Context Protocol (MCP) client, it needs a way to identify that client. When Paul Carleton and Aaron Parecki created the proposal SEP-991 on 2025-07-07, MCP supported two ways to do this. In pre-registration, either the client's developers or its users registered the client by hand with each server. In Dynamic Client Registration (DCR), the client registered just in time by sending its metadata to a register endpoint on the authorization server.

Pre-registration fit MCP poorly whoever performed it. A developer cannot register a client with a server that does not exist yet on the day the client ships, so developer registration is impractical. Handing the job to users produces a poor experience, because each user ends up managing credentials manually.

SEP-991, titled "Enable URL-based Client Registration using OAuth Client ID Metadata Documents", proposed an additional mechanism taken from draft-parecki-oauth-client-id-metadata-document-03. The client's identifier is itself an HTTPS URL, such as `https://app.example.com/oauth/metadata.json`, and that URL points to a JSON document holding the client's metadata. The proposal added this mechanism next to pre-registration and DCR as a third option.

SEP-991 is a Standards Track proposal with Final status. It is preserved as a historical record of the design as accepted, and protocol changes made after finalization do not appear in it. Anyone implementing MCP authorization should take the authoritative requirements from the current MCP specification and its changelog, and read SEP-991 for the reasoning behind the design.